**How does Claude get at our matter data and fit the way our team works? Is it all done with plugins?**

Plugins are only one of three building blocks, according to Anthropic's guide "Claude for the legal industry". Bringing matter data into Claude is the job of MCP connectors. Practice-area plugins do something different: they bundle the workflows that lawyers run most often. The third block is an open-source ecosystem, which lets in-house teams and firms extend Claude to match how they practice. Anthropic says that Claude connects through these three to the whole legal technology stack, from contract lifecycle systems and research platforms to e-discovery and data rooms.